**From no identity to full access in a Zoom App**

How much of a Zoom App a participant can use depends on what the app holds for that person. With no Zoom identity, the participant sees a limited UI. Once there is a Zoom identity, the app can use `promptAuthorize` to ask for authorization. When OAuth tokens exist, the whole app and all APIs are available. The Zoom plugin in Anthropic's `knowledge-work-plugins` repository names these three ordered stages Unauthenticated, Authenticated and Authorized, and together they form the authorization states of Zoom Apps guest mode.